**What happens if I ask Claude to vary a parameter that doesn't control the geometry?**

Claude is instructed to stop and tell you. Before anything else, the design-space-explore skill in Claude for Manufacturing has Claude read the Autodesk Fusion model's parameters and report which ones actually drive geometry. A driving dimension is one whose change makes the model regenerate. If a parameter you want to vary is not a driving dimension, Claude is to stop and say so rather than generate variants that silently ignore it. The details of this check are in the skill's `reference/parametric-check.md` file.